Disease-related events (DREs) are events common in a trial's study population, for example expected events. Section 8.3.5, Adverse Event Reporting, of the FDA clinical protocol template in Anthropic's clinical-trial-protocol skill asks protocol writers to list, as applicable, any DREs that will not be reported through the standard reporting process. Writers must also describe how these events will be recorded and monitored.